At the end of her rotation, Amara, a platform engineer at an online retailer, opens three browser tabs to reconstruct the week: the alerting tool, the chat workspace and the code host. She wants to know which of these to link to Claude Cowork so that it can write the on-call handoff itself.

Each connector, set up under Customize → Connectors, supplies one part of the brief. PagerDuty pulls every page from her shift with its ack time, its resolution and the alert that fired. Slack reads the incident channels and #support-escalations, where customer support raised issues during the week. GitHub lists every production deploy that shipped during the shift, with the change summary. The GitHub connector is optional for this task.